Disabling thinking on Claude Haiku 5.5 fixes the effort level for the conversation. The setting looks like this:

```
thinking: {"type": "disabled"}
```

While it is in place, a per-message `output_config.effort` that names a different level returns a 400 error. Per-message effort, available for this model on supported platforms, is the way to change effort mid-conversation. Applications that want a separate level for each turn should use adaptive thinking instead.